When a reply from Claude contains something that a user wants to report to Anthropic, the report can be started from inside Claude. Anthropic provides a built-in reporting tool that is reached from the response itself. The control that starts the reporting process is the "thumbs down" button on Claude's response.